Playbook positions are the group in the commercial-legal plugin's practice profile that holds a team's substantive contract positions. In this plugin from Anthropic's claude-for-legal repository, the group covers seven topics: liability caps, indemnity scope, IP ownership, data protection, termination, auto-renewal and price escalation. Each topic is stored along with its fallbacks. A user can change any of these through the `/commercial-legal:customize` skill without repeating the cold-start interview.